The `v1,` and `v1a,` signature schemes from Standard Webhooks serve different purposes in SEP-3415, the Model Context Protocol (MCP) Events extension created 2026-10-05. `v1,` is a per-subscription HMAC that the webhook receiver verifies before processing a delivery, so that forged or spoofed events are rejected. `v1a,` is optional asymmetric signing, with the public key anchored to the server's trusted origin. It addresses server impersonation by letting gateways allowlist known servers.